After the set of signing keys changes, do the signed log commitments in your archive need signatures from all the keys required today? For the Access Transparency log (beta, Compliance API), they do not. What counts is the moment of saving: one signature that verifies, from a key that was signing then, is sufficient. The every-required-key rule is reserved for newly fetched checkpoints, and this one-signature rule covers any checkpoint you saved earlier.